Carrying data from a CSV file into Excel, then into PowerPoint and finally into a PDF is one of the business workflows taught with Claude's Skills. Dashboards with charts and pivot tables, analysis of portfolios, investment reports and strategies for optimizing tokens are taught in the same place. That place is `notebooks/02_skills_financial_applications.ipynb`, the second notebook of the Claude Skills Cookbook, named "Financial Applications."